**What stops a text editor tool call with a path like `../../other_project/config.py` from touching files outside my working folder?**

The checks that you write. Anthropic's text editor tool on the Claude API (type `text_editor_20250728` for Claude 4 and later models) is a client-side tool: Claude sends a command and a `path`, and your application runs it in your environment. The tool therefore has access to your local filesystem, and proper security measures are your application's job.

Validate every file path to prevent directory traversal, which is the use of segments like `../` to climb out of the intended directory. Implement permissions checks as well. When a permission problem blocks an operation, return a `tool_result` with `"is_error": true` and a message such as "Error: Permission denied. Cannot write to file."